The day before a committee meeting, a risk officer at an insurer is asked which policy shortfalls have been flagged and are still unresolved. One of them was fixed last week, and management has decided to live with another.

She uses the `gaps` skill in the Regulatory Legal plugin for Claude. It is the open gaps tracker, and it shows what has been flagged and not yet closed. The command is:

```
/regulatory-legal:gaps
```

The skill is also meant for requests such as "what gaps are open", "gap tracker" or "remediation status". Two flags cover her remaining tasks. For the item that was fixed, she closes the gap with `--close GAP-ID`, putting the gap's identifier in place of `GAP-ID`. For the item that management chose to tolerate, she risk-accepts the gap with the `--accept` flag.